**Q: I expected some read-only viewer role to be enough for reading Claude token usage on Google Cloud. Is there one?**

Not among the predefined roles. On Claude Models on Google Cloud (Anthropic managed), `roles/claude.admin` is the sole predefined role that grants the permissions for the usage and cost analytics endpoints (beta) and for the legacy usage report, `GET /v1/organizations/usage_report/messages`. The analytics permissions are `usageAnalytics.list` for `/analytics/usage` and `costAnalytics.list` for `/analytics/cost`. Send these calls to the organization-level base URL and authenticate with Google Cloud credentials, because Anthropic Admin API keys don't work on this platform. The legacy cost report isn't offered there under any role.